**Q: I'm a new grad student and my plan is basically to bring CRISPR to the organism our lab works on. Is that always a bad project according to the Bio-Research plugin?**

Not always. The scientific-problem-selection skill in Anthropic's Bio-Research plugin covers this under the trap "Applying Existing Tool to New System." It says an idea like "Let's use CRISPR in my organism" can be valuable but risks crowding and incrementalism. The approach works when you are enabling a field that truly needs the capability. It fails when the tool is already widely applied, because the contribution will then be incremental. The self-check is whether the application will open new biological questions or just extend existing observations, and the skill tells Claude to help the user evaluate this honestly.